`spend_limit_increase_request_id` is the only path parameter of Get Spend Limit Increase Request, a beta organization endpoint in the Claude API. Its type is string, and its value is the ID of the spend limit increase request that should be retrieved. It fills the final segment of the URL:

```
GET /v1/organizations/spend_limit_increase_requests/{spend_limit_increase_request_id}
```